A Claude Tag artifact, the web page on claude.ai that a session publishes and links in a Slack thread, can be updated after it's published. There are two ways to get a change made: ask Claude in the Slack thread, or send Claude a comment on the page. Anyone who can post in the channel can send such a comment.